A freight forwarder's setup script runs twice by mistake. The second attempt to store the same tracking service token comes back as `409`, even though the hosts were listed in a different order.

The Claude Tag API (beta, Claude Enterprise only) returns `409` when adding or updating a credential would produce either of two overlaps inside one Bundle. The first is an exact duplicate: the same `allowed_hosts` and `path_prefixes`, regardless of order, as another credential that isn't read-only. The second is covering any host that a read-only credential covers, where different paths don't help. A read-only credential has `read_only` set to `true`, and the API can read it but not change or delete it.

The script can call `GET /v1/organizations/claude_tag/bundles/{bundle_id}/credentials` to find the existing credential, then update it rather than adding a copy.